Dmitri maintains an internal support tool written in Python that connects to a Model Context Protocol (MCP) server. He opens connections in several places and has pasted shutdown code after each one. In code review, a teammate finds a spot where he forgot it.

The connection he is handling is the Client Session from the MCP Python SDK. It requires careful resource management, because connections must be cleaned up properly when the work is done. The Claude Academy course "Introduction to Model Context Protocol" solves this by wrapping the session in a custom class, `MCPClient`, that handles all the cleanup automatically. Dmitri can write such a wrapper once and have the rest of his code use it, the way the course's class is used here:

```python
async with MCPClient(
    command="uv", args=["run", "mcp_server.py"]
) as client:
    result = await client.list_tools()
    print(result)
```